**If my WorktreeRemove hook fails while I'm deleting a background session, where do I see what went wrong?**

Look in agent view. When the hook exits non-zero and the directory at `worktree_path` is still there, Claude Code fails the removal, and the background session is kept along with the worktree. The refusal message in agent view tells you three things:

* How the hook ended, for example `exited 1`.
* The beginning of what the hook wrote to stderr.
* Whether deleting the session a second time will remove the directory anyway.

Since only the start of stderr is quoted, have your hook write its most useful error text first.